`MessageAccumulator`, found in the `Anthropic\Lib\Streaming` namespace of the Anthropic PHP SDK, turns the events of a streamed Claude API response into the complete message. That message includes parsed tool input, the stop reason and usage. Because the class does this assembly, application code should not join deltas (the partial pieces carried by stream events) itself.

```php
use Anthropic\Lib\Streaming\MessageAccumulator;

$accumulator = MessageAccumulator::forMessages();
foreach ($stream as $event) {
    $accumulator->accumulate($event);
}
if (!$accumulator->isComplete()) {
    throw new RuntimeException('The stream ended early');
}
$message = $accumulator->message();
```